**Q: If crm-autopilot sweeps my mail and calendar every week, how does it avoid logging last week's meetings again?**

It keeps track of where it stopped. In standing mode, the scheduled sweep of the crm-autopilot skill in Anthropic's small-business plugin, Claude is told to record the timestamp of each run. The next sweep starts from that point and pulls only what has arrived since. The skill's guide gives the reason plainly: re-logging the same meeting twice is a visible error, and it clutters the record that the business owner relies on. A customer meeting logged in Monday's run should therefore not be logged again the following Monday.